**Who still has to qualify when the product sets the limits**

Storing their own safety data and reviewing their own Safety Cases is what makes eligibility necessary for a customer served with Enterprise Frontier Safeguards (EFS) on Claude Platform through a tightly limited product. Everyone else using it can be served without being eligible. Zero data retention (ZDR, on certain models) is handled differently, and your account team explains how the check works there. These rules belong to non-promptable offerings, where the product reliably restricts Claude's instructions, output, or both.